**Do I have to write API calls just to try out an agent idea with Claude Managed Agents?**

No, you can start without code. The Claude Console, Anthropic's web interface for Claude Platform, has a visual agent builder for Claude Managed Agents (in beta). It lets you create an agent, configure it and test it interactively, and you can keep changing the configuration until the behavior looks right. Code comes afterward: once the agent works, you run it from your application through the API. The builder is at https://platform.claude.com/workspaces/default/agents/create/. It suits the early stage of a project, when you are still deciding on the system prompt and tools and want to iterate before writing any integration code.